`org:admin` is the scope that a Workload Identity Federation rule carries when a pipeline manages Claude API organization resources, such as `anthropic_workspace` or `anthropic_federation_issuer`, through Anthropic's beta Terraform provider. Two conditions come with it. Only the Claude Console can create a rule with that scope, and the rule has to target a service account whose `organization_role` is `admin`.